**I built my first Claude connector from the quickstart, so I'm on `@modelcontextprotocol/sdk` 1.32.2. I assume I can just add file uploads on top of that?**

Not on that version. `@modelcontextprotocol/sdk` is the package the Claude connector quickstart uses, and version 1.32.2 supports neither uploads (your tool receiving a file from Claude) nor downloads (your tool returning a file to Claude).

For file transfers, your MCP server needs a library version that supports MCP revision 2026-07-28. If you want uploads, the library also has to let a tool return an `input_required` result with your own `_meta`. Change your library version before writing the file tools. The files extension, `io.modelcontextprotocol/files`, is experimental, so expect it to change in breaking ways.